**Troubleshooting: I can't change the release channel in Claude Desktop**

The Release channel setting, found in Settings > Desktop app, lets you choose whether Claude Desktop updates to Stable versions (the default) or Latest versions. Your plan isn't the obstacle, because all plans include it in Claude for Mac and Claude for Windows. Work through these causes instead.

*You're on Linux or installed from the Microsoft Store.* Release channels aren't available there.

*The setting is missing on a managed computer.* When your IT team has set any Claude policy on the machine, Release channel doesn't appear. The app follows Stable, even if you selected Latest earlier.

*The setting is missing and you use Claude Desktop on a cloud provider.* Your IT team decides the channel in that case.

*The setting is grayed out on Windows.* Claude for Windows was installed with an older installer. The way to unlock the setting is to reinstall Claude Desktop from the Claude downloads page. Save anything you need beforehand, because reinstalling can put data stored on your computer at risk.

*Your app is out of date.* Update to Claude Desktop 4.29.0 or later.

*You selected "Latest" and nothing seems different.* The change applies only to the computer you're using, and it waits for the app's next update check. Close Settings and trigger one with Claude > Check for Updates on Mac or Help > Check for Updates on Windows. To confirm the channel, open About Claude, which displays "latest" after the version number while you're on Latest.